**Upgrade checklist: a chat application moving from Anthropic Java SDK 3.1.0 to 3.7.0**

This checklist covers the additions between those versions of the Anthropic Java SDK that touch a streaming chat application and its spending dashboard.

- [ ] **Evaluate message threads.** Support for them arrived in version 3.2.0 on 2026-10-23, so they are unavailable to code pinned at 3.1.0.
- [ ] **Find calls to the older usage and cost reports.** Version 3.2.0 marked those reports as legacy when it added usage and cost reports by dimension. Plan to move the dashboard to the newer ones.
- [ ] **Simplify stream handling.** Version 3.3.0, also dated 2026-10-23, made `StreamResponse` iterable. Where `response` is a `StreamResponse` and `render` is the application's own method, a for-each loop is enough:

  ```java
  for (var event : response) {
      render(event);
  }
  ```

- [ ] **Review the model list.** On 2026-11-09, version 3.7.0 added two models to the SDK, `claude-mythos-5-2` and `claude-fable-5-2`. Copy the identifiers exactly if the application lets users pick a model.
- [ ] **Consider parent organization views.** Version 3.7.0 also let the usage and cost reports be filtered and grouped by parent organization.

Because 3.2.0 and 3.3.0 share a release date, check the version number in the build file instead of the date. Threads and the dimension reports need 3.2.0, while the iterable stream needs 3.3.0.